Midway through a database migration, a consultant adds a rule to warn about destructive shell commands in Claude Code. He doesn't want to close the session he is working in, and he asks whether the rule only counts after a relaunch. With the hookify plugin from anthropics/claude-plugins-official, new rules are active immediately and no restart is needed.

The reason is that the hookify hooks are already loaded. They read the new rule files on the next tool use, so a file that `/hookify` has just written to `.claude/` applies from that point on. The command tells Claude to say so once the files exist: "Rules are active immediately - no restart needed!" The consultant can test his rule in the same session by asking Claude to run a command that should trigger it.